What should a developer look up when a Claude integration needs to carry an exchange over more than one turn, use a system prompt, or deal with the reason a response stopped? All three needs fall under one heading on Claude Platform. Multi-turn conversations, system prompts and stop reasons are counted among the core patterns of the Claude Messages API, alongside others, and a developer can expect to use such patterns in every integration built on Claude.